**Q: I keep pasting the same long prompt into Claude Code every week, along with a template file. What does the claude-code-setup plugin consider the right tool for that?**

A skill, meaning packaged expertise or a repeatable workflow. The decision framework in the plugin's claude-automation-recommender skill recommends skills for frequently repeated prompts or workflows, and for applying templates or scripts to tasks, since skills can bundle supporting files. Your case matches both. The framework's other reasons for a skill are document generation (docx, xlsx, pptx and pdf, which are also in plugins), project-specific tasks with arguments, quick actions invoked with `/skill-name`, and workflows that should run in isolation, which use `context: fork`.